Every few minutes, Priya, a backend developer, switches away from her editor to check whether her open pull requests have new review comments or need a rebase. She wants that chore to repeat by itself on her own machine while she works.

Claude Code's `/loop`, a bundled skill that ships with the CLI, fits this need. It schedules a recurring task locally for up to 3 days at a time. The pattern is `/loop <interval> /<command>`. The Claude Code team runs loops such as these:

```
/loop 5m /babysit
/loop 30m /slack-feedback
/loop 1h /pr-pruner
```

The first auto-addresses review, rebases and shepherds PRs every five minutes, which is Priya's case. The second puts up PRs for Slack feedback, and the third closes out stale PRs. Priya can run `/help` to see which commands are actually available in her session.